Logs from a real estate appraisal agent show its lookups lining up one behind another, even though the session has several session threads working on different properties. The tools run on the firm's hardware through `EnvironmentWorker`, the self-hosted worker helper in the Claude Managed Agents beta, and this queuing is its default: `max_concurrent_calls` is 1, so a session's tool calls run one at a time. Raising it lets calls from different threads run concurrently. In Python:

```python
worker = EnvironmentWorker(
    client,
    environment_id=environment_id,
    environment_key=environment_key,
    max_concurrent_calls=4,
)
```

TypeScript spells the option `maxConcurrentCalls` and Go spells it `MaxConcurrentCalls`. To lift the limit entirely, use `None` in Python, `null` in TypeScript, or `-1` in Go. Before raising it, the developer must confirm that the firm's tools are safe to call concurrently.